Ultracode was added to the effort slider in Claude Desktop's Code sessions in v1.11187.4, released on 2026-06-05. Choosing it did two things at once: it selected the highest effort level, and it turned on dynamic workflows. The dynamic workflows setting applied to the session in which Ultracode was chosen.